**How do I accept the gray suggested prompt in Claude Code? Or get rid of it?**

Prompt suggestions are the grayed-out text Claude Code shows in the prompt input, either an example command when a session opens or a proposed next prompt after Claude responds. Accepting one takes two steps: press `Tab` or `Right arrow` to put the suggestion into the input, then press `Enter` to submit it. To dismiss it, start typing your own prompt.

If you'd rather not see suggestions at all, turn off **Prompt suggestions** in `/config`, or set this environment variable:

```bash
export CLAUDE_CODE_ENABLE_PROMPT_SUGGESTION=false
```